**Which Skill Fits the Question? A Decision Guide for Competitor Shop Tracker for Etsy**

Competitor Shop Tracker for Etsy is a Claude marketplace plugin that includes the Makebox connector, which connects to mcp.makebox.ai, along with skills (named tasks, each suited to certain requests). Four of those skills can be told apart by how wide the seller's question is.

**If the question is about a whole category,** the match is top-shops-in-category. It shows the leading Etsy shops of a category, by sales, reviews or listings. A seller who asks who sells most in a category, or who wants top Etsy shops or best sellers in a niche, belongs here.

**If the question is about particular shops,** the match is compare-etsy-shops. This skill sets an Etsy shop against one or more competitors on four points: public figures, most viewed listings, prices and categories. Requests to analyze a shop, compare shops or find competitors call for it.

**If the question is about the price of one kind of product,** the match is compare-prices. It takes the seller's price and compares it with what top Etsy listings charge for the same kind of product. "What do others charge?" and "Is my price too high or too low?" are the questions it is meant for.

**If the seller sends a link to a competitor's listing,** the match is study-one-listing. It looks closely at a single public Etsy listing, covering the title, tags, price, details and options, and says what the seller can learn from it without copying.